**Q: I'd like to write my own design instructions for Claude Opus 4.6 and borrow the shape of Anthropic's example. How is that example laid out?**

Anthropic's sample system prompt for frontend aesthetics sits inside `<frontend_aesthetics>` XML tags. It begins by stating the problem to Claude outright:

```text
<frontend_aesthetics>
You tend to converge toward generic, "on distribution" outputs. In frontend design, this
creates what users call the "AI slop" aesthetic.
```

Next comes a list headed "Focus on:" with four entries: typography, color and theme, motion, and backgrounds. A second list, headed "Avoid generic AI-generated aesthetics:", names overused font families, clichéd color schemes, predictable layouts and component patterns, and cookie-cutter design. A short final paragraph asks for unexpected choices and variety before the `</frontend_aesthetics>` tag closes the block.